**How a user's own choices can hide an MCP App**

One person may see an MCP App on the Artifacts page in Claude while a colleague doesn't, because listing depends on each user's connector state. Three situations keep the app off a user's page: the user never connected the connector, the user turned the connector off, or the user set the tool marked as the global entry point to **Blocked**. That mark is what lets the app open from the page. Claude gives no error in any of these cases.